**Q: How do I stop injected prompts from corrupting the style guide I keep in a Managed Agents memory store?**

Attach that store with `access` set to `read_only`. Claude Managed Agents memory stores (beta) default to `read_write`, which lets a successful prompt injection save malicious content that later sessions trust. Read-only access is the right choice for reference material, shared lookups, and any store the agent has no need to change. A style guide fits that description. In the Python SDK:

```python
session = client.beta.sessions.create(
    agent=agent.id,
    environment_id=environment.id,
    resources=[
        {
            "type": "memory_store",
            "memory_store_id": store.id,
            "access": "read_only",
        }
    ],
)
```

You can still edit the guide yourself through the API or the Claude Console.